Plain verbs, sentence case and an absence of filler make up the conversational tone Claude should use for text in an interface, and that tone should also fit the brand and the audience. Every written element is limited to exactly one job. These copywriting rules are set out in the frontend-design skill, which Anthropic publishes on GitHub in the claude-plugins-official repository.